# The changing job of the terminal: the case of Warp

When the startup Warp launched in 2021, the terminal had seen no meaningful investment for three or four decades, according to Anthropic's case study of the company. Warp's team started with the terminal's fundamental UI and layered on AI features as language models became readily available. These were translation from natural language to shell commands, a chat assistant panel, and then "agent mode," which was one of the first command-line agents able to run commands and read files through direct terminal access.

For a time Warp's terminal agent was strongest at tasks the team called "shallow but broad": translating natural language commands, navigating CLIs and helping developers find syntax. Warp's team saw that change with Claude Sonnet 4, which let the agent take on full software development lifecycle work, including writing code, running tests, reviewing diffs and debugging across a codebase. Zach Bai, Warp's Head of Product Engineering, said, "With Sonnet 4, the thing we built began working in a way it never had before."

The acceleration of agentic coding also exposed limits. Teams putting autonomous coding agents into production found that the terminal, though the natural home for local development, wasn't built for it. Cloud runs demanded assembling runtime environments, visibility into agent actions, steering tools and ways to continue work locally.

The audience shifted too. The case study reported that marketers and analysts were using Warp's terminal to reach internal CLIs and data tools otherwise closed to them, with an agent handling the parts they don't know. "People who didn't know what a terminal was two years ago are now seeking Warp out and downloading it," Bai said.